**Which file has my tokens and which has my settings after signing in with `ant`?**

An OAuth profile created by `ant auth login`, the browser sign-in of the Claude API's `ant` CLI, consists of two JSON files under the directory `$ANTHROPIC_CONFIG_DIR`:

```
configs/<profile>.json       # settings
credentials/<profile>.json   # tokens
```

The tokens sit in the `credentials` folder and the settings in `configs`, each file named after the profile. If you haven't set `ANTHROPIC_CONFIG_DIR`, the location depends on the operating system. Linux and macOS default to `~/.config/anthropic/`, except that `ant` uses `$XDG_CONFIG_HOME/anthropic` when `XDG_CONFIG_HOME` is set. Windows defaults to `%APPDATA%\Anthropic`. To see the directory in use, read the `Config dir` value in `ant auth status`.